**Q: My understanding is that the MYOB plugin lets Claude create invoices and pay suppliers for me. Correct?**

No. The MYOB listing in the Claude marketplace describes MYOB MCP, the connection between Claude and your MYOB data, as a fast, read-only view of your MYOB Business numbers. Read-only means that it shows figures rather than creating or changing records. The numbers it covers, according to that listing, run from profit and loss to sales, receivables (what customers owe you) and payables (what you owe others). The listing says the results come as plain-language summaries and clear tables. It also marks the feature as currently in beta.